**Key and sign-in locations protected by the srt Windows profile grant**

The Windows (alpha) profile read grant of Anthropic Sandbox Runtime (srt) treats these key and sign-in locations in the profile as protected paths, never granted and denied to the sandbox group: `.ssh`, `.gnupg`, `.aws`, `.azure`, `.kube`, `.docker`, `.terraform.d`, `.wrangler`, `.vercel`, `.netlify`, `.claude`, `.config\gcloud`, `.config\gh` and `.config\configstore`. The same tools' Windows locations are protected too, including `gcloud`, `GitHub CLI`, `gnupg` and `terraform.d` under `%APPDATA%`, and `%LOCALAPPDATA%\heroku`.